**Get meeting quality scores (Zoom dashboard endpoint)**

Get meeting quality scores is one of the Zoom Account Dashboards endpoints covered by the granular OAuth scopes reference in the partner-built Zoom plugin, found in Anthropic's knowledge-work-plugins repository. The reference gives it two scopes that differ only in their suffix:

```
dashboard:read:meeting_quality_score:admin
dashboard:read:meeting_quality_score:master
```

Although the endpoint name says "scores", the resource part of the scope is the singular `meeting_quality_score`.